# Glossary: preserved-thinking controls on the Claude API

**Prefix check.** When a request replays a `thinking` block, the Claude API verifies that the conversation before the block is unchanged. The block's `signature` records that conversation, so an edit to earlier history fails the check.

**`thinking-binding-controls-2026-08-01`.** The beta that adds `input_transformations` to responses. Without it, drops are silent.

**`block_binding.prefix_mismatch_behavior`.** The setting, nested under `thinking`, that decides what a failed prefix check does. It takes `"error"` or `"drop_block"`. No other spelling is documented, so production code writes this name exactly. The fragment omits other `thinking` settings:

```json
{"thinking": {"block_binding": {"prefix_mismatch_behavior": "error"}}}
```

**`input_transformations`.** The response-body field that reports dropped thinking. It is the contract for detecting drops.

**Diagnosis header.** A response header that is best-effort and unpublished. It may fail to arrive for a real drop, and a pipeline that reads nothing else misses each such drop.

**`thinking_mismatch_allowed`.** What is recorded for a failed check when a request sends the beta header alone, sets no `prefix_mismatch_behavior`, and gets no error. Nothing is dropped. Such a run locates history edits in production, but it says nothing about the cost of enforcement; measuring that cost takes an explicit `prefix_mismatch_behavior`.

**`"drop_block"`.** The value that drops invalid blocks so that requests keep succeeding. The edit remains in place, and it has a price:

- Claude can spend extra output tokens rebuilding reasoning it can no longer read, on every turn if something changes on every turn.
- The prompt cache is invalidated from the first dropped block onward.
- Output quality and latency can be affected.